**Locating a folder's hooks and noticing failed managed hooks in Claude Code**

Someone deciding whether to trust a folder can see where its hooks are declared, thanks to a trust dialog warning that Claude Code 2.1.329 added on November 19, 2026. A different problem, hooks in managed settings failing to load, was made visible by the same release. In Claude Desktop and other non-interactive hosts, that failure produces a warning in the conversation.